**Q: I'm on the Anthropic TypeScript SDK release that introduced context management, but I can't find a way to clear thinking. Am I overlooking it?**

You are three minor versions early. Version 0.65.0 of the Anthropic TypeScript SDK, dated 2025-09-29, added support for Claude Sonnet 4.5 along with context management features. The ability to clear thinking in context management was added about a month afterward, in version 0.68.0 on 2025-10-28.

That means 0.65.0, 0.66.0 and 0.67.0 all include Claude Sonnet 4.5 and context management support but predate the clear-thinking capability. Upgrading to 0.68.0 brings you to the first release that had it.